The seat pool matters for Claude Enterprise organizations whose plan draws members from a finite number of purchased seats. On such a plan, an invite created through the Admin API takes a seat while it is still pending, before anyone accepts. Three events give the seat back to the pool: the invite is withdrawn, the invite expires, or the member is removed later.